The Attentive MCP server, which connects an Attentive account to Claude and other AI assistants, lists tools for campaign work in its Claude marketplace entry. They include three that create (`create_campaign`, `create_campaign_message`, `create_campaign_message_group`), three that delete (`delete_campaign`, `delete_campaign_message`, `delete_campaign_message_group`) and three whose names begin with `get_` (`get_campaign`, `get_campaign_message_group`, `get_campaign_metrics`). The names refer to campaigns, their messages, their message groups and their metrics.